To save a call, a game studio's release script skips its final step whenever a plugin build fails review. A teammate proposes reading whichever version is currently live and sending that back. Both shortcuts are wrong for the Plugins API in Claude Enterprise.

A pin keeps members on a chosen version while new uploads are stored. Every pipeline run should send this request, including runs that promote nothing and runs where the wanted version is already served:

```
POST /v1/organizations/plugins/{plugin_id}
{"served_version_id": "<the version you want served>"}
```

Each successful request sets the pin through the API again and cancels any wait. The ID must come from the pipeline's own record of the versions it has set. The plugin's current `served_version_id` is unsuitable, since it might name a version that someone saved in claude.ai.